Class 6, genuine one-sided record, in the `data-consolidate` skill of Claude for Manufacturing covers cases such as an ERP part that has never been produced, a machine in the CMMS (maintenance system) that appears in no production record, or a supplier with no purchase orders in the window. Usually nothing is wrong. The skill detects it when the key is well-formed, no normalization produces a match, and the absence is consistent with the record's own type and dates. It proposes no fix and follows "Report, do not alarm," unless another data source contradicts the record.